**Telling Anthropic that a connector accepts identity assertions**

Once a Claude connector's server accepts identity assertions, its developer states that on the listing at https://claude.ai/directory/manage. Selecting **My server accepts ID-JAG tokens (jwt-bearer grant)** triggers a check of the server's metadata. **Identity sources your server accepts** takes **Claude-issued**, **IdP-managed** (issued by the customer's identity provider), or both. The URL of the setup documentation goes in **Setup guide for admins** before saving. These options open from **Declare support** on the **Auto-connect** card, which covers Enterprise Managed Auth for Team and Enterprise plans. Anthropic marks Verified listings only.